To keep using a plugin from Claude Code's deprecated `claude-community` marketplace, switch to the copy on claude.ai, provided you sign in to Claude Code with a claude.ai account. Add the plugin to your account at claude.ai/plugins, and the next time Claude Code starts it fetches the plugin in the background. Don't worry if the new copy is marked as not loaded at first, since that can last until you disable the community copy. Check the download from your shell:

```bash
claude plugin list
```

Look under `Synced from claude.ai` for the entry `<plugin>@synced`.